**Do I have to write the tool-calling loop myself in PHP?**

*Claude asks for a tool, my code runs it, I send back the result, and around we go. Is there a helper for that cycle in PHP? We may deploy on Microsoft Foundry later, if that matters.*

A helper exists, and Foundry does matter. The Anthropic PHP SDK offers a tool runner, which handles that cycle for you. It is a beta feature, reached through `$client->beta->messages->toolRunner()`.

The call starts from the client's `->beta` property, and two platform clients lack that property. Through at least SDK version 1.22.0, neither `Foundry\Client` (Microsoft Foundry) nor `MantleClient` (Amazon Bedrock) has `->beta`, so the tool runner can't be called from them. With those two clients you write the manual tool loop, which is the cycle that you described. Budget for that work if the move to Foundry is likely.